**Surely Claude Opus 5.6 has interleaved thinking on every AWS route? I'd been treating the two Bedrock listings as one.**

They're separate listings, and Claude Opus 5.6 appears in only one of them. Interleaved thinking, Claude's reasoning between tool calls, is available in the Messages API for Claude Opus 5.6 on Amazon Bedrock (bedrock-runtime) and Claude Platform on AWS, as well as on the Claude API and Claude Models on Google Cloud (Anthropic managed). The plain Amazon Bedrock platform doesn't list it.

Four other models follow the same pattern: Claude Fable 5.2, Claude Opus 4.6, Claude Sonnet 5.6 and Claude Sonnet 4.6. All are available on those four platforms and absent from the Amazon Bedrock list. If you're on plain Amazon Bedrock, Claude Opus 5.5 and Claude Sonnet 5.5 are among the listed choices.